API keys are the fallback credential for Anthropic's beta Terraform provider (`anthropics/anthropic`) on the Claude API, meant for cases where neither preferred method works. Those methods are a Workload Identity Federation profile in a pipeline and an `ant auth login` sign-in at a terminal. Even when a key is used, it stays out of the `provider "anthropic"` block, and so does any token, because a saved plan would contain it.

```hcl
provider "anthropic" {
  organization_id = var.organization_id # no key or token here
}
```